Priya manages engineering at a logistics company whose developers merge changes many times a day. A security review she ran last month already describes code that no longer exists, and she wants something that keeps up.

On October 21, 2026, Anthropic announced in its Claude changelog a beta version of Claude Security built around that problem, under the headline "Claude Security keeps scanning as your code changes." The entry lists three things the version does: it follows repositories, it tracks findings (the issues it reports) until they are fixed, and it connects to other tools by API and MCP. The changelog files the update under the Security department and the Enterprise account type, so Priya's first step is to check that her company is a Claude Enterprise customer.